**Runbook: a token was saved to agent memory**

*Applies to Claude Managed Agents memory stores (public beta, `agent-memory-2026-07-22`), Python SDK.*

**Why it matters.** A memory store holds text files that outlast a session and are returned verbatim to later sessions that mount the store. Credentials, API keys and tokens must never be kept there; vault `environment_variable` credentials exist for that purpose. When one has been written anyway, two cleanups are needed, because the text can sit both in the memory and in its memory versions, the immutable `memver_...` snapshots taken at each change.

**1. Find the affected versions.** List them with their text and note the IDs that contain the token.

```python
for v in client.beta.memory_stores.memory_versions.list(
    store.id, memory_id=mem.id, view="full"
):
    print(v.id, v.operation)  # inspect v.content for the token
```

**2. Remove the memory.** Address it by its own ID and name the store as a keyword.

```python
client.beta.memory_stores.memories.delete(mem.id, memory_store_id=store.id)
```

**3. Redact each affected historical version.**

```python
client.beta.memory_stores.memory_versions.redact(version_id, memory_store_id=store.id)
```

The HTTP equivalent is `POST /v1/memory_stores/{memory_store_id}/memory_versions/{version_id}/redact`.

**What to expect afterwards.** Redaction empties four fields and no others: `content`, `content_sha256`, `content_size_bytes` and `path`. The actor and the timestamps survive, so the record still shows who made the change and when. Two new fields, `redacted_at` and `redacted_by`, document the redaction itself. Since `path` is among the cleared fields, a redacted version no longer shows where the file lived.

**Other uses.** The same redact call serves for PII and for data covered by a user-deletion request.